# Worked example: an off-format bid in the `supplier-quote-request` comparison

The supplier-bid contract in Anthropic's claude-for-manufacturing plugin includes a sample bid from Example Metalworks for black oxide on part PN-4471-B. Part of that record reads:

```yaml
supplier_name: "Example Metalworks"
approval_status: not_confirmed_approved
currency: null
breaks:
  - quantity: 50
    uom: each
    unit_price: null
    as_quoted: "$240 per lot of up to 100 pcs"
  - quantity: 200
    uom: each
    unit_price: null
    as_quoted: "$410 for 200"
conformance: off_format
restatement_requested: true
```

The comparison at step 12 of the `supplier-quote-request` skill treats these fields as follows.

**Prices.** Both breaks (quoted quantities with their prices) have a null `unit_price`. Each cell therefore says *not quoted per unit*, with "$240 per lot of up to 100 pcs" or "$410 for 200" next to it. The bid is unranked at both quantities, and neither cell shows 0. The comparison may display $410 divided by 200 under the label *derived from a lot price, not quoted*, but it never ranks on that figure.

**Currency.** The field is null. No conversion takes place, and a bid with an unstated currency is not ranked against other bids, such as the USD bid from Example Finishing in the same event. Bids stated in two different currencies get the same handling: each remains in its own currency and they are not ranked against one another.

**Approval.** The status `not_confirmed_approved` does not hide the bid. It stays on the comparison, and a recommendation of it would have to name the requalification the supplier needs first.

**Format.** Because `conformance` is `off_format`, the bid is listed together with its `fields_missing`, which here include "currency" and "price validity". The skill also drafts a request asking the supplier to restate the bid.